**Changing how Claude works in a channel with Claude Tag**

To edit a channel's instructions or otherwise tailor Claude's behavior there, open that channel's Configure page on claude.ai. Claude Tag gives two routes to it. One is the **Configure** link at the bottom of any reply from Claude. The other is a command: send `@Claude !configure` in the channel, and a link to the page arrives as a reply in the thread. Both lead to the same place. In a Slack Connect channel, one shared with another company, `!configure` is not available.